**Will a long script in my skill eat up context?**

*I want to bundle a fairly big utility script with an Agent Skill for Claude Code, but I believe Claude has to read the whole thing before it can use it. Won't that burn tokens?*

It doesn't have to read it. A script in the skill's directory can run without its contents being loaded into Claude's context window. The script executes, and only the output it produces consumes tokens.

The instruction you give decides this, so state in SKILL.md, the skill's main instruction file, that Claude should run the script, not read it. The agent skills open standard suggests keeping such executable code in a `scripts/` folder inside the skill directory.